**Q: I asked Claude's analytics chat for our least active users and only got 20 names, though we have far more seats than that. Did the query get cut off?**

That is the expected cap. In analytics chat, the Enterprise plan tool for plain-language questions about your organization's Claude usage, user-level results are limited: a query that lists individual users returns up to 20 users at a time. The limit applies to lists such as top spenders, inactive seats, and least active users. So a question like "Which seats haven't been used in 30 days?" may show 20 users even when more seats match, and you shouldn't read such a list as the complete count.